**Two sets of instructions seem to conflict about the same stop: another feature's guidance says one thing, Resumable Messages says another. Do I combine them?**

Don't merge them. What decides it is whether the request enables Resumable Messages, the Claude Platform beta (header `resumption-2026-10-08`) that resumes an unfinished turn from a token. If it does, the Resumable Messages fixes replace the steps that other features give for that same stop.

The Resumable Messages steps sometimes hand you to other guidance themselves. For example, when the connection drops during a turn's first request, no token has arrived yet, and you follow the error recovery steps for streaming messages. These fixes apply only to requests that have Resumable Messages enabled.